Devraj has a rough idea for a new Model Context Protocol (MCP) capability and wants others to try a prototype. He has held off for weeks, believing that a formal proposal has to be written first.

An Experimental extension fits. SEP-3392 (Extension Lifecycle, created 2026-09-25) defines it as a prototype that can start before or after a SEP is drafted, by either of two routes. An Extension Maintainer, meaning someone listed in a repository's `MAINTAINERS.md`, MAY add it under `specification/experimental/` in an existing `ext-<area>` repository. That takes only Extension Maintainer approval: a pull request approved by an Extension Maintainer other than its author. Alternatively, any Maintainer MAY create an `experimental-ext-<name>` repository, where everything is Experimental and no stage directories are needed. If Devraj holds neither role, he needs someone who does. The extension MUST also stay associated with a Working Group or Interest Group.